An online course marketplace has two kinds of assistant. A staff member hand-tunes the single help-centre bot every few weeks. Separately, whenever an instructor publishes a course, software must generate a tutor for it with nobody involved. The developer wonders whether one method should serve both.

Claude Managed Agents offers two equivalent routes to an agent, the persisted configuration that sessions reference by ID. One is a version-controlled file synced with the `ant` CLI command `ant apply`. The other is the SDK call `agents.create()`, its in-code equivalent.

Files plus `ant apply` are preferred for anything a human maintains, which covers the help-centre bot. `agents.create()` is for provisioning programmatically, which covers the tutors. The developer should still call it once per course and persist the ID. Calling it on every student request would accumulate orphaned agents and add create latency each time.